# Glossary for building agents on the Claude API

**Tool call.** A request that Claude emits to perform an action. Claude produces the call, and the developer's code handles it.

**Harness.** The developer's code that receives Claude's tool calls and decides what happens to them. It matters because Claude doesn't know the application's security boundary, its approval policy or its UX surface. What a harness is able to do with a call depends on the shape in which that call arrives.

**Bash tool.** A tool through which Claude issues shell commands. Its value is reach: almost any action can be carried out this way. Every bash call looks alike to the harness, however, since it is a single opaque command string whether Claude is listing a folder or removing one. The harness gets no hook tied to a particular action, so it has nothing specific to intercept, gate, render or audit.

**Dedicated tool.** A tool for one action, with typed arguments that belong to that action. When a call to it arrives, the harness knows which action is being requested and with which values.

**Promotion.** Moving an action out of bash and into a dedicated tool. Claude Code supplies an example motivated by rendering: asking the user a question is a tool there, so the question can appear as a modal, present options, and block the agent loop until it is answered.

**Interleaved thinking.** Thinking that happens between tool calls in an agent loop. Adaptive thinking, set with `thinking: {type: "adaptive"}` on a Claude API request, interleaves it automatically.